**We're tidying up old agent memory stores, and a colleague told me that archiving one is permanent. Is that true, and what could we still do with it afterwards?**

Your colleague is right. The Anthropic Terraform provider's documentation for `anthropic_beta_memory_store` states that archiving a memory store can't be undone. Once a store is archived, you can't attach it to new sessions, you can't create or update its memories, and you can't update the store itself. Several operations remain available: you can read its memories, delete them, redact their versions, and delete the whole store. The data source's `archived_at` attribute shows when the store was archived, in RFC 3339 format, or `null` if it hasn't been.